Anthropic's legal team began its effort to build Claude workflows in a conference room, where members whiteboarded their pain points. According to Anthropic's December 2025 account, they asked what drained their energy, what felt repetitive and what prevented impactful work. The resulting list was long. It included marketing review turnaround that stretched for days, contract redlining that took hours of manual comparison, privacy impact assessments that required recreating formats from scratch, and physical mail triage.